**Adding Claude to a JVM build**

*Half our services build with Gradle and the older ones still use a pom.xml. What goes in each so we can call Claude Managed Agents from Java?*

Both builds pull in the same library, the Anthropic Java SDK, which is what a Java program uses for Claude Managed Agents (beta). The group is `com.anthropic`, the artifact is `anthropic-java`, and the version is `3.27.0`. For the Gradle services:

```kotlin
implementation("com.anthropic:anthropic-java:3.27.0")
```

For the Maven services:

```xml
<dependency>
    <groupId>com.anthropic</groupId>
    <artifactId>anthropic-java</artifactId>
    <version>3.27.0</version>
</dependency>
```